**Our marketplace migration is finished, and I like tidy configs. I assume `expectedName` was only needed for the switchover, so I can delete it now?**

Keep it. After you move a plugin marketplace to a new source in Claude Desktop on 3P, `expectedName` should stay on the new `allowedPluginMarketplaces` entry. That field holds the marketplace's `name` from `marketplace.json`, in the same letter case.

The risk is any device that hasn't loaded the new source yet. If `expectedName` is absent, that device removes the old marketplace and uninstalls its plugins, which is the outcome the move procedure (Claude Desktop 3.6556.1 or later on every device) exists to prevent.